**Decision guide: reading a Zoom Rivet failure**

The Rivet SDK runbook in the partner-built Zoom plugin (GitHub repository `anthropics/knowledge-work-plugins`) contains a fast decision tree for integrations built with `@zoom/rivet`. It maps four symptoms to the places worth checking before deeper debugging.

| Symptom | What the runbook points to |
|---|---|
| API calls work but events fail | Wrong endpoint URL, port or path (`/zoom/events`), or a bad webhook token |
| OAuth install fails | Redirect URI or state store mismatch, or an unsupported receiver mode |
| Several modules collide | Duplicate ports, or shared env keys mapped incorrectly |
| Lambda flow has issues | Receiver type mismatch, or a missing `webhooksSecretToken` |

Several of these branches lead back to the credentials that the same runbook asks developers to confirm early on.

**If the trouble involves events or Lambda,** look at `webhooksSecretToken`. It is the value used for webhook verification, and the runbook marks it as required for receiver flows, which are the flows where the app takes in events.

**If the trouble is the OAuth install,** look at `redirectUri` and `stateStore`. User OAuth modules need both, and a mismatch in the redirect URI or state store is one of the listed causes. The receiver mode is the other thing to check, since it may be unsupported.

**If more than one module is running,** compare the ports for duplicates and review how shared env keys are mapped. The runbook's credential list calls for a `clientId` and `clientSecret` for each module's auth flow, plus an `accountId` for S2S (server-to-server) modules.